The `inbound/` folder is part of the litigation-legal plugin, also called the Litigation Counsel Plugin, in Anthropic's GitHub repository anthropics/claude-for-legal. It holds the triage and response work for legal correspondence that reaches the company from outside. Five kinds of item belong there: demand letters received, subpoenas served on the company, regulator inquiries, preservation demands, and cease-and-desist letters aimed at the company.